The prompt cache read rate is a share of a Claude model's base input price, and the share changes with the model. Claude Fable 5.2 and Claude Fable 5.1 charge 2.5%. Claude Opus 5.6, Claude Opus 5.5, Claude Sonnet 5.6 and Claude Sonnet 5.5 charge 5%. The standard rate is 10%, which is what applies to Claude Haiku 5.5. Quoting one percentage for every Claude model is therefore inaccurate, even within the four latest models.